A product manager at a publishing house is planning three Claude features and asks where speed and cost can be improved. One lets editors question a manuscript repeatedly, one is a running chat with authors, and one lets marketers refine a blurb request through several quick attempts.

All three match the uses where prompt caching is particularly valuable: users frequently referencing the same documents, continuing conversations, or iterating on similar prompts within a short timeframe. Prompt caching has Claude write its processing of an input to a cache on the first request and read it back on follow-ups, giving faster responses and lower costs.

The team should keep the repeated material, such as the manuscript or earlier chat messages, exactly the same, because matches must be exact. The short timeframe matters because the cache lives for 5 minutes, according to the Claude Academy course "Claude with Google Cloud's Vertex AI".